The connection check for a gateway in Claude Tag's Federated agent access runs only against an HTTPS host with no path. The console sends two `POST` requests to the address, each with an empty body and a test token. It doesn't follow redirects, and the check can take up to a minute. If the check runs many times in quick succession, the console refuses it and says how long to wait.